Grading consistency matters to a small team whose app scores practice essays for a high-school debate league. Their lead asks a question nobody can answer: does the model name in their settings always point to one fixed version, or can it move? A junior developer proposes rerunning ten sample essays every night and watching for drift.

Reading should come before that experiment. Claude Platform documents how model IDs, aliases and pinned snapshots work on the "Model IDs and versioning" page, https://platform.claude.com/docs/en/about-claude/models/model-ids-and-versions. A model ID is the string that identifies a model on a given platform, and that page is where the team learns how to interpret theirs.

The string can vary by platform. Claude Fable 5.1 is `claude-fable-5-1` on the Claude API, `anthropic.claude-fable-5-1` on Amazon Bedrock, and `global.anthropic.claude-fable-5-1` on Amazon Bedrock (bedrock-runtime).